`broadcastNotification` is a private method of `EmailSyncService` in the Listeners specification of the email-agent demo (anthropics/claude-agent-sdk-demos). It takes a notification produced by a listener, which is an event-driven TypeScript script, and delivers it to all connected WebSocket clients. The method loops over `this.clients`, an array of `WebSocket` objects, and sends each one the notification serialized as JSON.

```typescript
private broadcastNotification(notification: any) {
  for (const client of this.clients) {
    client.send(JSON.stringify(notification));
  }
}
```